Listing Anthropic's outbound IP addresses in `ipRules` handles Anthropic's network path to a restricted Azure Key Vault, but the person doing the setup needs one too. Any `az keyvault key` command in the setup for Claude's customer-managed encryption keys (CMEK) has to originate from an address the vault permits. Both requirements apply when the vault's network default action, `networkAcls.defaultAction`, is `"Deny"`.